**Q: Zoom Meeting SDK, Windows, C++. What's the call order to join a meeting?**

The zoom-meeting-sdk-windows skill, part of the partner-built Zoom plugin in anthropics/knowledge-work-plugins, uses this order. Include `<meeting_service_interface.h>`. Call `CreateMeetingService(&meetingService)` to obtain an `IMeetingService*`, and stop if the pointer is null. Register an event listener with `SetEvent` before joining. Fill a `JoinParam`, pass it to `Join`, and compare the returned `SDKError` with `SDKERR_SUCCESS`.

```cpp
#include <meeting_service_interface.h>
#include "MeetingServiceEventListener.h"

IMeetingService* meetingService = nullptr;

CreateMeetingService(&meetingService);
if (!meetingService) return false;

meetingService->SetEvent(
    new MeetingServiceEventListener(&OnMeetingJoined, &OnMeetingEnds, &OnInMeeting)
);

JoinParam joinParam;
// fill joinParam here

SDKError err = meetingService->Join(joinParam);
if (err != SDKERR_SUCCESS) return false;
```

`MeetingServiceEventListener` is the example's own class, derived from `IMeetingServiceEvent`, and its three arguments are callback functions for joining, meeting end and being in the meeting.